**Pasted a full-screen screenshot into Claude Code and it got rejected as too large. Fix?**

Shrink it. These two Claude Code errors mean a pasted or attached image is over the API's size or dimension limits:

```text
Image was too large. Double press esc to go back and try again with a smaller image.
API Error: 400 ... image dimensions exceed max allowed size
```

Resize the image before you paste it, or retake the screenshot so that it covers only the relevant region instead of the whole screen. The API accepts up to 8000 pixels on the longest edge for a single image, or 3000 pixels when more than 20 images are in context. If the error keeps coming back, update Claude Code.